**Where the `Clicked.` message comes from**

A click method that returns nothing still leaves Claude with something to read: a brief confirmation, `Clicked.` in this case. If the driver has more to report, it may hand back one line of text, which follows the confirmation in a text block of its own. This holds for drivers built on the SDK computer toolset, which is in beta for Python and TypeScript. It covers every computer tool except three that have dedicated result types, namely `screenshot`, `zoom` and `cursor_position`.